Project attachments and whole-Enterprise-Grid attachments are examples of what the Claude Tag API (beta, Claude Enterprise organizations only) treats as unsupported. Once a Bundle has one, the API refuses changes to its instructions, repositories, plugins, credentials, and domain entries, with deleting credentials as the single exception. Diagnosis is awkward: most unsupported attachments have no Bundle target (the record of a Bundle attached to a Slack channel or workspace), so the Bundle's list of targets might not show them.